Some tools on an MCP server leave their environment unmodified, and a server author can tell clients so through a tool annotation, a boolean hint about the tool's behavior. The signal has to be set deliberately, because the default value is false. Clients should not treat it as a security guarantee or make security-critical decisions from it alone. According to the best practices reference of the mcp-builder skill in Anthropic's `anthropics/skills` repository, the annotation for this purpose is `readOnlyHint`.